**Flags for a new campaign with `quickdesign meta publish`**

`quickdesign meta publish` in the QuickDesign CLI creates a new Meta campaign from flags: `--account`, `--page`, `--name`, `--objective`, `--budget`, `--pixel`, `--design` (repeatable, once per design), `--caption`, `--cta` and `--url`. The `--budget` amount is read in the major unit of the ad account's currency, and `quickdesign meta accounts` shows which currency that is.

```bash
quickdesign meta publish \
  --account act_X --page 1234567890 \
  --name "Summer Sale UGC" --objective OUTCOME_SALES \
  --budget 50 --pixel 987654 \
  --design 1234 --design 5678 \
  --caption "Feel the difference" --cta SHOP_NOW --url https://shop.example.com \
  --wait --human
```